Web search and code execution each get an individual `supported` flag in the example record that the Claude Models API returns for one model. Their keys are `web_search` and `code_execution`, and a third flag beside them reports overall support for the group. That group is `server_tools`, located under `capabilities` in the response of Get a Model (`GET /v1/models/{model_id}`).

```
capabilities.server_tools.supported
capabilities.server_tools.web_search.supported
capabilities.server_tools.code_execution.supported
```